**Quick one: which Claude Cowork skill checks whether an offer fits our pay ranges?**

Use `/comp-analysis`, one of the 9 skills in the Human Resources plugin for Claude Cowork. It benchmarks a proposed offer against your company's comp bands. People sometimes reach for `/draft-offer` here, but that skill has a different job: it drafts the offer letter with comp details and terms. When the question is how a proposed number sits relative to your bands, `/comp-analysis` is the one to run. You need the plugin added to use it, and where an admin manages plugins it may not be available yet.